**"Never delete a section": a `customize` guardrail**

The `customize` skill in Anthropic's employment-legal plugin (anthropics/claude-for-legal) tells Claude never to delete a part of the practice profile. When a user asks to "remove" a jurisdiction, Claude is to offer this marker instead:

```
[Not currently staffed — retain rules for re-entry]
```

Claude should also explain that setting the jurisdiction to `[Not configured]` will drop state-specific flagging.